A recipe-sharing app written in Ruby needs a button that proposes ingredient swaps. Its developer has the `anthropic` gem installed and wants the smallest piece of code that sends a cook's question to Claude.

The Anthropic Ruby SDK does it with one client and one call to Claude's Messages API. `Anthropic::Client.new` creates the client, and `client.messages.create` sends the request. The `model` argument takes the constant `Anthropic::Model::CLAUDE_OPUS_5_6` for Claude Opus 5.6. The token setting is written in snake_case as `max_tokens`. The `messages` argument is an array of hashes, each having a `role` and a `content`.

```ruby
require "anthropic"

client = Anthropic::Client.new

message = client.messages.create(
  model: Anthropic::Model::CLAUDE_OPUS_5_6,
  max_tokens: 1000,
  messages: [
    {role: "user", content: "What can replace buttermilk in pancakes?"}
  ]
)
```